The working folder in Claude Cowork's thread-to-decision workflow also serves as a fallback input. When connectors, which let Claude work directly with your tools, aren't an option, you can drop exported email chains or pasted threads into the folder. A text export such as pricing-thread-export.txt or a PDF such as vendor-email-chain.pdf gives Claude the conversation it needs to write a decision log entry.